A contributor is testing how Anthropic's small-business plugin delivers a report to Canva. After one connector call he has several options in hand but no link to give the owner, and he suspects a failure.

Nothing failed. Under the plugin's `canva` output preference, a skill creates a Canva Doc in two calls through the Canva connector. The first is `generate-design`, with design type `doc`, verbatim on, and the full content in the query. It returns candidates, not a design. The second is `create-design-from-candidate`, run on the first candidate, and it returns the design id and link that are handed back to the owner. Where the connector offers `create-design`, the skill uses it in place of that pair.

If Canva is not connected during the run, the skill says so and falls back to the visual artifact, the default HTML page, without blocking the deliverable.